A product marketer at a home-goods retailer searches the company drives for "brand" and gets a mess: spec sheets for an item with "brand" in its name, the same template saved in both Box and SharePoint, and a few barely relevant leftovers. She asks what a structured discovery process would throw out.

In Tribe AI's Brand Voice plugin for Claude Cowork, the discover-brand skill's triage excludes three kinds of result. Anything with a ranked score below 0.1 is dropped; the ranked score is a document's weighted factor score multiplied by its category's trust weight. Clearly irrelevant results are dropped too, with the example given being "brand" used in a product name rather than in brand guidelines. Duplicate content already captured from another platform is also excluded. Her spec sheets would go as irrelevant, and the second copy of the template would go as a duplicate.